A verification skill, meaning a Claude Code skill that checks Claude's own finished work, is the skill recommended to build before any other. Without it, checking depends on the user's memory: after a refactor, someone has to remember to ask Claude to run the tests, or to read the diff personally. Missing that step a single time is enough for bad code to slip through. The verification skill removes the dependency on remembering.